**The advisor tool accepts two advisors under Claude Fable 5.2**

The advisor tool, in beta, pairs an executor model with an advisor model, and each has its own `model` value. A Claude Fable 5.2 executor works only with an advisor set to `claude-fable-5-2` or `claude-mythos-5-2` (the latter for verified organizations). Advisors that a Claude Fable 5 executor allowed, Claude Fable 5 and Claude Opus 5.5 among them, now produce a 400 error. Change both values in the same edit.